Users of Claude Code or Cowork who want to search for people and companies and enrich accounts from inside those products can add an MCP (Model Context Protocol) server integration in one click. The Claude marketplace offers this integration as the RocketReach plugin, and its listing names Claude Code and Cowork as the two products it serves.